**Replacing a flagged `Glob` path rule in Claude Code**

If Claude Code warns that a path rule on the `Glob` tool isn't matched by file permission checks, keep the path and change the tool name. Those checks consult just two rule types, `Edit` and `Read`, and the one that stands in for `Glob` is `Read`. No replacement is called for in `--allowedTools`, because a `Glob` rule passed there is accepted with no warning. In every other location, write `Read(path)` where you had `Glob(path)`.